A man who runs a cycling apparel store on Shopify has months of order data and no idea which columns hint at unhappy buyers. He asks what is actually worth watching.

The review-reputation skill in Anthropic's Small Business plugin lists four Shopify patterns worth surfacing, on the reasoning that customer behavior leads reviews by weeks:

- **Fulfillment time drifting up** across a period. Claude compares the window being examined with the prior one and reports both numbers.
- **Repeat refunds** against one product or one date range.
- **Partial or split shipments rising.**
- **First-order customers who never came back,** reported as a share of the window.

For the apparel store, a report built this way would state fulfillment time for this period beside the period before, point to any product that keeps being refunded, and give the non-returning first-time buyers as a proportion.